The system prompt of a Claude Managed Agents agent (beta) with dynamic workflows enabled tells the agent which jobs deserve a workflow run. It should name the tasks in the agent's domain that call for one, such as scanning a whole repository or checking many sources, along with the small tasks the agent should handle itself. The instruction "always use a workflow run" should never appear, since each agent in a run consumes tokens.